The AI Producer by OpusClip plugin, which creates editable talking-head videos in chat, follows a sequence set out in its Claude marketplace listing. A user first uploads footage. The user then directs four kinds of edit in chat: cuts, captions, reframing and motion graphics. After that, the user opens the AI Producer preview, where the video can be refined or exported.